Only some staff at a telecom help desk are supposed to view customers' browsers, yet Arjun finds that his server would hand an agent token to anyone who asks for one. The co-browsing guide in the partner-built Zoom plugin (anthropics/knowledge-work-plugins) recommends verifying agent credentials before generating a Zoom Cobrowse token. Its example checks the app's database:

```javascript
// Verify agent credentials before token generation
async function validateAgent(agentId) {
  const agent = await database.agents.findOne({ id: agentId });
  
  if (!agent || !agent.cobrowseEnabled) {
    throw new Error("Agent not authorized for cobrowse");
  }
  
  return agent;
}
```

The function rejects two cases: no agent record exists for that ID, or the record lacks the `cobrowseEnabled` flag. Both throw "Agent not authorized for cobrowse". Otherwise it returns the agent record. Arjun would run this check ahead of signing the token.